Within the Mythos family, Amazon Bedrock (bedrock-runtime) lets Claude Mythos 5.2 and Mythos 5.1 continue working while a slow tool call stays open, but Claude Mythos 5 is left out. The remaining supported models are Claude Fable 5.2, 5.1, and 5; Claude Opus 5.6, 5.5, 5, and 4.8; Claude Sonnet 5.6, 5.5, and 5; and Claude Haiku 5.5. This support applies outside AWS GovCloud and only to InvokeModel calls, with Converse excluded. The Messages API feature that these 13 models support is async tools.